**One picker entry that uses the 1M window in Claude Desktop on 3P**

An administrator of Claude Desktop on third-party (3P) may want a model shown once, with new conversations on it using the 1M context window. For a single model whose deployment accepts 1M-token requests, its `inferenceModels` entry takes `prefer1m: true` alongside `supports1m: true`. One key extends the behavior to all entries that set `supports1m` and, when model discovery fills the picker from a gateway, to all models the gateway marks as supporting 1M. That key is `modelPrefer1mContext`:

```json
{
  "modelPrefer1mContext": true
}
```